**Two issuer URLs, and which claim holds yours**

Each Claude Managed Agents workload authorization grant (beta, available by request) is a JWT involving two issuer URLs. One is an Anthropic URL for the customer that runs the agents. The other identifies your own authorization server, and the grant reproduces it exactly as it appears in that server's metadata. Your URL is the sole entry of an array, as in `["https://auth.example.com"]`, and that array is the `aud` claim.